**Interactive connectors in Claude: opening the whole tool**

Interactive connectors are Claude connectors that show a connected tool inside Claude. Anthropic's Claude changelog announced that they can now open the whole tool rather than a small live view. The tool can appear in one of two layouts: beside the conversation or in full screen. The capability is conditional, since it works only where the particular connector supports it.